Sana maintains a Model Context Protocol (MCP) server that generates marketing reports in the background. Her logs show clients occasionally sending answers for a job identifier that the server does not recognize, and her handler currently replies with success anyway.

The MCP Tasks Extension (SEP-2663, created 2026-04-27, Final) recommends a different reply. Clients deliver answers to an asynchronously running task with `tasks/update`, naming it by `taskId`. When that `taskId` does not correspond to a known task, the server SHOULD return a JSON-RPC error. The empty acknowledgement is the response for success.

An unknown task differs from an unknown key inside `inputResponses`: for a known task, the server SHOULD ignore responses whose key is not currently outstanding. Sana adds a task lookup at the top of her handler and returns an error when it finds nothing. SEP-2663 is a historical record, and the current MCP specification is authoritative.